# Runbook: moving a server tool to a newer version in a live conversation

Use this procedure when a Claude Messages API conversation is under way and one of its Anthropic-defined server tools should switch to a newer version. It depends on the `inline-tools-2026-09-15` beta header and a model that supports mid-conversation system messages, such as `claude-opus-5-5`.

1. **Confirm that the tool is eligible.** A by-value definition is an ordinary `tools` entry placed in a message. It may be a custom tool or an Anthropic-defined client or server tool, with its normal settings, `cache_control` and `defer_loading` among them. Computer use and browser use are the exceptions during the beta. Defining either in a message yields a 400 error, so declare them in `tools` and add them by reference.

2. **Append the new definition under the existing name.** Add a `role: "system"` message containing a `tool_addition` block. Its `tool` object has type `tool_definition`, and the newer entry goes in `definition`. From that message onward, the new definition supersedes the old one. The same step revises a custom tool's schema.

3. **Check the tool type.** A newer version of the same tool is accepted under the old name. A different type of tool under that name is rejected with a 400 error and `error.details.error_code` equal to `tool_name_conflict`.

4. **Carry the tool's own beta header forward.** Dated tool types retain their separate headers. If the server tool you defined requires one, include it on every later request in this conversation, and not only on the request that introduced the definition.